# Design note: sorting Claude Code sandbox failures by remedy

Our team runbook for Claude Code's Bash sandboxing groups errors by the kind of action that resolves them, so that nobody edits settings for a problem that needs a restart.

**Group 1: restart or change environment.** `Sandboxing is disabled for the rest of this session` ends when Claude Code is restarted. If `/status` lists `Sandbox not running`, or `/sandbox` offers only its **Dependencies** tab, the underlying reason gets fixed and the restart follows. Both `Sandboxing requires WSL2` and `Sandboxing needs WSL2` mean moving to WSL2. One Git error belongs here as well: `Unable to create '…/index.lock'` is resolved by restarting at the repository root.

**Group 2: do the work elsewhere.** After `gpg: signing failed: No secret key`, the commit happens outside the sandbox. After `unable to unlink old`, the developer finishes outside Claude Code, and after `could not lock config file .git/config`, the developer runs the command outside Claude Code.

**Group 3: investigate the connection.** A sandboxed command that cannot reach a host, meaning a website or server, gets two checks before any change: whether the host was allowed, and whether the program being run uses the sandbox network proxy.

Every entry starts from the exact error text, which `Ctrl+O` reveals by opening the transcript viewer.